Full instruction strength and intact reasoning are both obtainable when guidance changes mid-session on the Claude API. Rewriting `system` delivers the strength but breaks preserved thinking, the check by which models like Claude Mythos 5.2 and Sonnet 5.5+ tie each `thinking` block to the prompt, tools and messages before it. Adding the change at the tail with system-prompt authority invalidates nothing, and blocks produced afterwards are checked against a record that includes it. The vehicle is a mid-conversation system message, appended after a user message:

```json
{"role": "system", "content": "..."}
```